While writing typed handlers for a grocery-delivery app's internal tooling, Samuel wonders how many kinds of browser step his code might receive. He has handled navigation and tabs and suspects there are many more.

His suspicion is right. In the beta Messages API on the Claude platform, the type `BetaBrowserToolUseBlock` is a union, meaning a value that can be any one of several block types, and it has 31 members. Among them are `BetaBrowserNavigateToolUseBlock` and the blocks for `list_tabs`, `new_tab`, `switch_tab`, `close_tab`, `read_page`, `get_page_text` and `read_console`.

The blocks for those tab and reading actions share `type: "tool_use"` and `toolset_name: "browser"`, and each has its own fixed `name` and its own `input` type. For example, `BetaBrowserGetPageTextToolUseBlock` has `name: "get_page_text"` and an input of type `BetaBrowserGetPageTextInput`. Samuel can branch on `name` to route these blocks, and full coverage of the union means accounting for all 31 types.